Everything at a tide-forecasting startup is automated, and an engineer wants the deploy pipeline to generate the agents' token-signing key on each run. These commands should run once instead.

For agent identity on self-hosted Claude Managed Agents, where the server signs short-lived tokens that name agents, create the key at the top of the extracted archive:

```bash
mkdir -m 700 agent-identity
openssl genpkey -algorithm RSA -pkeyopt rsa_keygen_bits:2048 -out agent-identity/signing-key.pem
```

Then export the public keys, which land in `issuer-files/.well-known/`:

```bash
CMA_AGENT_IDENTITY__ISSUER=https://agents.example.com \
CMA_AGENT_IDENTITY__KEY_FILE=./agent-identity/signing-key.pem \
  ./cma-server export-issuer -out issuer-files
```

The first variable is the issuer URL, where the keys get published, and the second points at the private key. Repeating these steps can overwrite the key and publish a different one. The MCP servers and gateways that receive the tokens then refuse the ones that your servers send.